**When an npm global install of Claude Code can't auto-update**

People who installed Claude Code globally with npm could end up with an install that was unable to update itself. As of the May 28, 2026 release (2.1.153), Claude Code reported this condition with a notice, displayed one time only. The fixes were listed by `/doctor`, and the outcome of the most recent update attempt appeared in the output of `claude doctor`.